**`artifactsEnabled` and related artifact feature keys**

`artifactsEnabled` is the managed-configuration key named "Allow Artifacts" in Claude Desktop on 3P, the third-party deployment of the desktop app. Five related keys sit with it under Capabilities: `liveArtifactsEnabled` ("Allow Live Artifacts"), `artifactsDesignEnabled` ("Allow Design"), `artifactsSlidesEnabled` ("Allow Slides"), `artifactsDesignSystemsEnabled` ("Allow design systems") and `artifactsDesignSystemPlugins` ("Design systems"). All six have the Admin Console badge, so they work with that deployment type as well as the default delivery routes.